Priya maintains a small server for a wine importer. Staff want to click through an interface instead of reading plain text replies, and she wonders what she has to learn before she can give them one.

MCP Apps fit her goal. They are interactive UI applications built on the Model Context Protocol (MCP), and they combine two MCP primitives, or basic building blocks: tools and resources. In a typical MCP App project, the server registers a tool and serves the UI as a resource, which is rendered in a secure iframe.

Because an MCP App depends on both pieces, familiarity with MCP tools and with MCP resources is recommended before building one. If Priya has only worked with tools so far, resources are the primitive she should study next.